Claude's pricing page at claude.com/pricing compares seven plans in two groups. The individual group has four plans: Free, Pro, Max and Ultra. The organization group has three: Team, Enterprise (self-serve) and Enterprise (sales-assisted). Anthropic attaches two conditions to what it lists there. The prices shown don't include applicable tax, and both prices and plans are subject to change at Anthropic's discretion.